# How to set up a basic automatic PR review with Claude Code Action

These steps follow the basic example, without progress tracking, from `docs/solutions.md` in the anthropics/claude-code-action repository.

1. Trigger the workflow on `pull_request` with the types `opened` and `synchronize`. The `synchronize` type means new commits.
2. Run the job on `ubuntu-latest` and grant `contents: read`, `pull-requests: write` and `id-token: write`.
3. Check out the code with `actions/checkout@v6` and `fetch-depth: 1`, then call `anthropics/claude-code-action@v1` with the API key secret, a `prompt` and `claude_args`.
4. Include `REPO` and `PR NUMBER` in the prompt, which the guide advises always doing for context.
5. State what to review and how to post the feedback.

```yaml
name: Claude Auto Review
on:
  pull_request:
    types: [opened, synchronize]

jobs:
  review:
    runs-on: ubuntu-latest
    permissions:
      contents: read
      pull-requests: write
      id-token: write
    steps:
      - uses: actions/checkout@v6
        with:
          fetch-depth: 1

      - uses: anthropics/claude-code-action@v1
        with:
          anthropic_api_key: ${{ secrets.ANTHROPIC_API_KEY }}
          prompt: |
            REPO: ${{ github.repository }}
            PR NUMBER: ${{ github.event.pull_request.number }}

            Please review this pull request with a focus on:
            - Code quality and best practices
            - Potential bugs or issues
            - Security implications
            - Performance considerations

            Note: The PR branch is already checked out in the current working directory.

            Use `gh pr comment` for top-level feedback.
            Use `mcp__github_inline_comment__create_inline_comment` (with `confirmed: true`) to highlight specific code issues.
            Only post GitHub comments - don't submit review text as messages.

          claude_args: |
            --allowedTools "mcp__github_inline_comment__create_inline_comment,Bash(gh pr comment:*),Bash(gh pr diff:*),Bash(gh pr view:*)"
```

The prompt names four review areas: code quality and best practices, potential bugs or issues, security implications and performance considerations. It routes top-level feedback through `gh pr comment` and specific code issues through the inline comment tool with `confirmed: true`, and it restricts output to GitHub comments. The guide's expected output is review comments posted directly to the PR, with inline annotations where appropriate. Pull requests from forks are skipped unless `allow_fork_prs` is `true`.